**Missing facts and repeat searches after trimming search output**

After a developer shortens a search tool's output for a Claude API agent, two symptoms can appear: the agent searches again for text it already received, or its answer omits facts it needed. One possible cause is that repeated passages were swapped for back-references. Removing duplicates is fine, provided each passage appears once in full with the queries that matched it and its citation label. What to avoid is the pointer substitution, in which a repeat becomes a note like "already shown above".